**`log_keys` order: algorithm first, then signer, then age**

`log_keys` is ordered on two levels in the Access Transparency transparency log (beta). Across algorithms, ECDSA keys precede keys of any other algorithm. Within a single algorithm, the first entry is the key now signing new checkpoints, and the remaining entries run from newest to oldest. The array, part of the Compliance API's `GET /v1/compliance/transparency_log/keys` response, always contains at least one key.